`extras` is the optional last argument of `tool()`, the TypeScript Agent SDK function that defines MCP tools. It has three optional fields. `annotations` provides MCP behavioral hints to clients. `searchHint` is a one-line capability phrase shown in the deferred-tool list when tool search is active. `alwaysLoad: true` keeps the tool's full schema in the initial prompt instead of deferring it.

```typescript
extras?: { annotations?: ToolAnnotations; searchHint?: string; alwaysLoad?: boolean }
```